A dog walking marketplace keeps each walker's Slack tokens in a home-made database table, with four helper methods: open a record, add a token, replace a token and retire the record. The developer wants to know what the equivalents are for an agent that uses Slack's tool server.

Claude Managed Agents has vaults for this. A vault holds credentials for MCP servers, the tool servers that an agent declares by URL, and a session attaches it with `vault_ids: [vault.id]`. The Ruby SDK groups the operations under `client.beta.vaults`:

| Home-made helper | Ruby SDK call |
|---|---|
| Open a record | `client.beta.vaults.create` |
| Add a token | `client.beta.vaults.credentials.create` |
| Replace a token | `client.beta.vaults.credentials.update` |
| Retire the record | `client.beta.vaults.archive(vault.id)` |

Calls on the vault itself sit directly on `vaults`, while the two that handle a credential sit one level deeper, on `vaults.credentials`.